Each morning a small script at a veterinary clinic's software vendor sends one test message to Claude Sonnet 5, just to confirm that the model behind its appointment-reminder texts still answers. The script shows that the model works today, but it says nothing about next spring.

Claude Platform answers both questions on the "Model deprecations" page at https://platform.claude.com/docs/en/about-claude/model-deprecations. It gives the lifecycle status of every Claude model, meaning whether the model is still supported, and the retirement commitment, meaning how long Anthropic commits to keeping it available.

For Claude Sonnet 5 (`claude-sonnet-5`), released June 30, 2026, the status is Active (legacy), and retirement comes not sooner than June 30, 2027. The model is still available, although Anthropic suggests considering a migration to Claude Sonnet 5.6, the current Sonnet model.